**`workflow_run.error` is a report, not an ending**

`workflow_run.error` comes from the server in Claude Managed Agents (beta) for an error of a workflow run (one execution of the agent's multi-agent program) or for a start it refused. Its `error` has a `type` and a `message` that is safe to log. A run ending in `error` receives this event, with the same error, before `workflow_run.status_ended`. Log it and check `workflow_run_id`: `null` means no run started, and any other value means you keep tracking until `workflow_run.status_ended`.